The troubleshooting guidance in the plugin-dev plugin's command-development skill covers two common problems with Claude Code slash commands. For a command that does not appear, it advises checking that the file is in the correct directory, that the `.md` extension is present and that the content is valid Markdown, and restarting Claude Code. For arguments that do not work, it advises verifying the positional `$1`, `$2` syntax, checking that the `argument-hint` frontmatter field matches actual usage, and making sure there are no extra spaces.